SEP-1302, the Model Context Protocol (MCP) governance proposal created on 2025-08-05, listed a free-for-all creation process for Working Groups and Interest Groups among the alternatives it rejected. It acknowledged that such a process would be very community-driven. Its objection was that overlap between groups would quickly fragment conversations and collaboration to an untenable level, and it concluded that a centralized point of discernment is needed.